The Rate limits page of the Claude Console (`platform.claude.com/spending/rate-limits`) is where an organization seeks Message Batches API limits above the Scale tier. Contacting sales through that page is the standard route to these Custom tier limits. Two platforms work differently: on Claude Platform on AWS and on Claude Models on Google Cloud (Anthropic managed), the organization uses **Request higher limits** on the same page, if that option is shown.